Luis analyses weather data on remote machines that his group's tool creates on demand. He wants the Claude Desktop connection to carry a clear label, use one particular private key and default to his project folder.

Three fields of an `sshHostCommands` entry cover this:

- `name` is the label in the environment selector, up to 200 characters on one line.
- `sshIdentityFile` is the path to his private key. Omitting it makes Desktop use his SSH configuration or SSH agent.
- `startDirectory` is the default folder on the remote machine. It starts with `/` or `~/`, or is just `~`.

```json
{
  "sshHostCommands": [
    {
      "id": "devbox",
      "name": "Dev box",
      "command": "acme-dev create",
      "sshIdentityFile": "~/.ssh/id_ed25519",
      "startDirectory": "~/forecasts"
    }
  ]
}
```

`name` is required and the other two are optional; `acme-dev create` stands for his tool. Desktop v3.6556.0+ (macOS, Linux) or v4.16336.0+ (Windows) is required, signed in with a Claude account.